**Q: If I filter usage and cost data by `science` in Claude's organization Analytics API, I get all Claude Science use, right? And what is `claude_tag`?**

Not necessarily all of it. In the `BetaAnalyticsUsageCostProductFilter` type of the Claude platform's beta organization Analytics API, `science` is Claude Science. However, use of the Claude Science plugin in chat and Cowork can be reported under `chat`, `cowork` or `chat_cowork_unified` instead, so a `science` filter can miss that plugin use.

The `claude_tag` value is Claude Tag, the Claude product in Slack. Watch the spelling: `BetaAnalyticsUsageCostProductFilter` writes it with an underscore, while a separate type, `BetaAnalyticsProductFilter`, writes it with a hyphen as `claude-tag`.